Users of Hiro's agent complain that answers take half a minute. His first instinct is to optimize the function the agent calls, though he has never measured it.

The Claude Cookbook "Tool evaluation" notebook, written in Python, reports the two timings separately. Each task has an overall Duration, and each tool has a `durations` list with one entry per call. In the sample report (September 10, 2025) with `claude-sonnet-4-6`, single calculator calls took about 0.0001 seconds. Whole tasks ran far longer: the compound interest task took 18.64s with 6 calls, and the projectile task took 31.06s with 12 calls. Even twelve calls added up to roughly a thousandth of a second inside the calculator.

Hiro runs his tool through the notebook and sets the per-call `durations` against the task Duration before deciding whether the function deserves the tuning.